Reading the request-building code is one of two ways to profile where a Claude API workload's tokens go; the other is pulling reports from the Usage and Cost Analytics API. The code read produces an estimate and takes over when the reports are out of reach, either because no credential for them exists or because the traffic runs on a cloud platform they do not cover. It also stays necessary when the reports are available, since structural facts such as an inlined manual, the depth of an agent loop or the `max_tokens` setting appear in no usage report.